Tom is cautious about a database migration script. He will be away from his desk and wants to supervise Claude Code from his phone using the Manual setting he is used to, but the task he started at claude.ai/code doesn't list it.

The available permission modes depend on how Claude Code is running. A cloud session, which runs on a cloud VM, offers three: Accept edits, Plan, and Auto. A local session in the terminal offers all modes. A local session with Remote Control, which runs on your machine while you chat from elsewhere, offers Manual, Accept edits, Plan, or Auto from claude.ai and the mobile app.

For Manual mode from a phone, Tom should use a local session with Remote Control. It keeps running only while the session stays open on his machine.